**Advice column: what my agent can reach, and what stays stored**

*A reader writes:* "I'm configuring an agent for Claude Managed Agents in the Claude Console. It should use a remote MCP server, some tools and a custom skill that a colleague wrote. Where does each piece go, and what happens to session data afterward?"

Start with the server. The builder, which is in beta like Managed Agents itself, has an MCP servers field for remote servers, and you add yours by its URL. You also authenticate the agent in that field so that it can act on your behalf.

Tools come next, and the Tools field offers two things: a pre-built agent toolset and MCP tools. Your colleague's skill goes elsewhere. Skills is its own field, and it attaches skills from your organization's library, whether Anthropic skills or custom ones.

As for the data, a Managed Agents session is a stateful resource. Its transcript stays in place until you delete it. Managed Agents is not eligible for zero data retention (ZDR), and the only exception is self-hosted Managed Agents under Legacy ZDR.

One more limit belongs in the same answer. HIPAA eligibility does not extend to Managed Agents or to any sub-feature of it, and that status covers `/v1/agents`, `/v1/sessions` and `/v1/environments`. Any workload that requires HIPAA eligibility should not depend on this feature.